Payroll at an engineering firm came in under plan, and the HR business partner is asked why. She recalls late start dates, two resignations and some senior hires, but she needs an orderly way to size each cause.

For payroll and people-cost variances, the variance-analysis skill in Anthropic's finance plugin (repository anthropics/knowledge-work-plugins) uses headcount/compensation decomposition. The total variance is actual compensation minus budget compensation, split into five parts (HC means headcount):

```
1. Headcount variance    = (Actual HC - Budget HC) x Budget Avg Comp
2. Rate variance         = (Actual Avg Comp - Budget Avg Comp) x Budget HC
3. Mix variance          = Difference due to level/department mix shift
4. Timing variance       = Hiring earlier/later than planned (partial-period effect)
5. Attrition impact      = Savings from unplanned departures (partially offset by backfill costs)
```

Her late starts belong under timing variance, the resignations under attrition impact, and a shift toward senior levels under mix variance.